Timeouts and unforeseen failures in a Python MCP tool need readable messages just as HTTP status errors do. In the example given by the mcp-builder skill in anthropics/skills, a timeout raised as `httpx.TimeoutException` yields "Error: Request timed out. Please try again." An exception that is neither a timeout nor an `httpx.HTTPStatusError` is reported by its type name:

```python
return f"Error: Unexpected error occurred: {type(e).__name__}"
```

Both messages come from `_handle_api_error`, the shared error-formatting function in the skill's Python MCP Server Implementation Guide.